Eight students send work to a newly hired professor at all hours, and she wants one place to see what is waiting for her decision.

Claude for Law School Clinics, a plugin in Anthropic's anthropics/claude-for-legal repository, provides the `/supervisor-review-queue` command for this. It is a professor command that shows what work is waiting and offers three actions: approve it, edit it or return it.

The queue is optional. It applies only if formal review is enabled, and formal review is one of the plugin's three supervision models, so a clinic using another model would not rely on it. She sets the supervision style during the one-time `/cold-start-interview`. If she enables formal review, she runs `/supervisor-review-queue` to work through the pending student items.